**Why `/notes-archive/todo.md` is missing from a `/notes/` listing**

Suppose a memory store holds `/notes/todo.md` and `/notes-archive/todo.md`, and a listing filtered to `/notes/` shows only the first. That result is expected: `notes-archive` is a different path segment from `notes`, and the filter matches complete segments only. The filter value is also required to finish with a trailing slash. Both rules belong to `path_prefix`, a query parameter of the Claude API's beta List Memories endpoint, `GET /v1/memory_stores/{memory_store_id}/memories`.